`[Stopped after 10 tool-use turns]` is a message from the Kotlin client in the Model Context Protocol (MCP) "Build an MCP client" tutorial. It means that Claude was still requesting tools when `MAX_TOOL_TURNS`, the cap on rounds of tool calls for one query, ran out. Raising the cap or narrowing the query fixes it. The client adds the message when the last response still contains a `tool_use` block:

```kotlin
if (wantsTools) finalText.add("[Stopped after $MAX_TOOL_TURNS tool-use turns]")
```